Mei, a release engineer, stored two secrets on her team's Claude Tag Bundle: one for a ticketing service and one for GitHub. Ticket updates go through, yet pushes to GitHub from an Anthropic-hosted environment show no sign of her token.

This matches how Bundle credentials work. A Bundle credential is a secret for an outside service, added through the beta Claude API endpoint `POST /v1/organizations/claude_tag/bundles/{bundle_id}/credentials`. Once it exists, sessions that use the Bundle can reach the credential's hosts and paths with any HTTP method, and Claude Tag adds the credential to those requests. That is why reading, creating and deleting tickets all work.

There are exceptions in an Anthropic-hosted environment: the behavior does not apply to Claude's fetch tool, nor to API requests and Git operations on GitHub. Mei's pushes fall under the GitHub exception.